Terraform and CloudFormation lead to different repairs when Anthropic's IAM access to a customer-owned Amazon S3 bucket is removed in Enterprise Frontier Safeguards (EFS, in beta). Both aim to bring the roles back exactly as they were. With Terraform, run the apply command from the header of the bucket's Terraform file again, in the same folder, with the same region and values. If the folder is gone, contact your Anthropic account team at once. With CloudFormation, contact the team at once, and don't delete or update the stack or create a second one for the bucket.